Four interviewers have met the finalist for a nursing supervisor job, and the department head has to make a decision by Friday. Their ratings sit in the system the hospital uses to track applicants, and she would like to bring them into Claude and compare them.

According to its Claude marketplace listing, BrightHire can retrieve interviewer scorecards and candidate assessments from the user's ATS, the applicant tracking system where an employer keeps its candidate records. The listing gives Greenhouse as its example of such a system, in the words "from your ATS (e.g., Greenhouse)." Scorecards and assessments are the material the department head is after, and the listing says BrightHire analyzes hiring data as well as retrieving it. Among the tools it names is `get_scorecards`. The listing, with its "Add to Claude" link, is at claude.com/marketplace/plugins/brighthire.